Samuel, a computer science student on Windows, already fixed an `${APPDATA}` path error by adding the expanded `%APPDATA%` value to the `env` key in `claude_desktop_config.json`, the file that tells Claude Desktop which servers to start. His Filesystem Server still refuses to load.

Claude Desktop launches this Model Context Protocol (MCP) server with `npx`, the Node.js tool named in the configuration's `command` field. On Windows, `npx` may keep failing when npm has not been installed globally.

Samuel can test for that by looking for `%APPDATA%\npm` on his system. It exists when npm is already installed globally. He finds nothing there, so he installs npm globally from a command line:

```bash
npm install -g npm
```

Had `%APPDATA%\npm` been present, the global install would already have been in place and this command would not have been needed.